Typing is slow for Hana this month because her wrist is in a brace. She is drafting lesson plans on her MacBook and wants to ask Claude things out loud without leaving her word processor.

The Claude desktop app lets her speak to quick entry, the small Claude window that opens over the app in use. She first turns the speaking option on in Settings. After that she presses Caps Lock, talks, and presses Caps Lock again. This Caps Lock method is for the Mac.

Voice and dictation are not limited to the desktop app: they also work on the web and on her phone. What the desktop app adds is a fast way to reach them from any app. One exception matters for her colleague who runs Linux, where the desktop app is in beta: dictation isn't available on Linux yet.